Telling a declined request from an ordinary answer, and learning why it was declined, takes two reads of a Claude Opus 5.6 response. A decline by the safety classifiers is marked with `stop_reason: "refusal"`. The reason is expressed as a refusal category, which Java and PHP code finds at `stopDetails.category`, C# and Go code finds at `StopDetails.Category`, and the Messages API names `stop_details.category`. Teams arriving from Claude Opus 5.5 with working refusal-reading code can keep it as it is.